After a diligence brief is drafted, the lawyer is given a set of options and chooses among them. Draft the X, escalate, get more facts, watch and wait, and something else are the five default branches of this next-steps decision tree, though they are only a starting point and should be tailored to the brief at hand. "The tree is the output; the lawyer picks," says deal-team-summary, the skill in the corporate-legal plugin of Anthropic's claude-for-legal repository that ends its work this way.